An interaction flowchart maps the possible inflection points of a support conversation, which depend on what the user requests. Anthropic's customer support agent guide notes that customers building with Claude sometimes find this visualization helpful when they split an ideal interaction into tasks. The split gives a good sense of the range of interactions that test cases for the Claude chatbot need to account for.